Priya is the only developer at a small travel agency. She has been asked to let support staff join a session that a customer shares from the booking site, and her first attempt fails in several ways. She wants one place that pairs symptoms with fixes.

The Zoom plugin, a partner-built Claude plugin in the anthropics/knowledge-work-plugins GitHub repository, has such a page. Its cobrowse-sdk skill includes a troubleshooting file titled "Common Issues" for Zoom CoBrowse SDK integrations, at this path:

`partner-built/zoom-plugin/skills/cobrowse-sdk/troubleshooting/common-issues.md`

The file opens with quick diagnostics and then lists symptoms with their fixes. Priya can look up stale documentation links, confusion over who creates the session, two competing PIN values, agent desk error `30308`, and friction with plain HTML/Express integrations.